**Agent Skills data retention**

Agent Skills in the Claude API are eligible for neither zero data retention (Legacy ZDR or the beta Enterprise Frontier Safeguards ZDR) nor HIPAA readiness. The rating is the same for both ways of using them: the `/v1/skills` endpoint, and `/v1/messages` with `skills`. Skill data is retained according to Anthropic's standard policy. An organization under either arrangement shouldn't rely on the API to block the feature.